To be sure that a retired key stops working, a Keycloak administrator has to do more than load the new keys. For a self-hosted Claude Managed Agents deployment, the fresh key set goes without delay into both the deployment's client and the identity provider of type **JWT Authorization Grant** that represents the deployment. A removed key can still be usable after both updates if one last action is missed. That action is clicking **Save** on the **Settings** tab of the deployment's client.